An administrator of a third-party Claude Desktop deployment who wanted Chat and Cowork merged ahead of the November 10 rollout to all orgs could opt in from v2.31226.0 (2026-10-08). The merged experience, which has Cowork's agentic capabilities, is called Unified Claude and was in beta. Opting in meant setting one key to `standard`, spelled exactly so, because `Standard` or any other unrecognized value counted as `off`, which disabled both Chat and Cowork but not Code. Omitting the key kept the two surfaces separate until that November date. The key is `desktopHome`.